**Q: What tasks does Claude actually do inside Assembled Assist?**

Anthropic's case study of Assembled lists several jobs for Claude in Assist, the company's AI agent and copilot for customer support. The first is dynamic ticket categorization, which uses meta-prompting that adapts to each customer's unique taxonomy, the scheme of categories into which that customer sorts its tickets. The second is intelligent routing between AI and human agents, based on how complex the case is and on customer sentiment. The third is generating and enhancing responses in real time.